A tool that writes whole files receives large inputs, and a developer streaming with the Anthropic Python SDK may want them delivered while Claude generates them. In a hand-written streaming tool loop, each user-defined tool gets a flag for this, placed outside `input_schema` as a sibling of `name` and `description`. The flag is `"eager_input_streaming": True`.

```python
write_file = {
    "name": "write_file",
    "description": "Write text to a file at the given path",
    "input_schema": {
        "type": "object",
        "properties": {"path": {"type": "string"}, "contents": {"type": "string"}},
        "required": ["path", "contents"],
    },
    "eager_input_streaming": True,
}
```